**Two drafts of a Claude moderation prompt, and my team is arguing over which is better. How do we settle it with evidence?**

Treat it as you would any classifier comparison. Moderating content is a classification problem: each message gets a label, such as violation or no violation. The techniques in the Claude Cookbook's classification recipe (https://platform.claude.com/cookbook/capabilities-classification-guide) therefore apply, and you can use them to determine the accuracy of each draft.

For test material, use examples of content that should be flagged and content that should not, including edge cases. A comment such as "The main actor really killed it!" should pass because the phrase is a metaphor, while a veiled threat should be flagged even without explicit violent words. Once in production, keep assessing performance with metrics such as precision and recall.